The Fire Risk Index widget is part of the Tomorrow.io Weather MCP App, a plugin in the Claude marketplace that displays interactive widgets in Claude conversations. It shows wildfire danger, expressed as the Fire Weather Index, together with wind conditions. A single Fire Risk Index widget can cover up to 6 locations. It is the app's wildfire-risk widget among the eight it offers.